**Turning Markdown sections into RAG chunks**

When Markdown files reliably mark their sections with `## ` headers, those markers can serve as the cut points for a RAG (Retrieval Augmented Generation) application on the Claude API. A regular expression matching a newline followed by `## ` finds them. Plain text or PDFs without clear structural markers don't suit this method. It is structure-based chunking, written in Python as `chunk_by_section`:

```python
import re

def chunk_by_section(document_text):
    pattern = r"\n## "
    return re.split(pattern, document_text)
```